Microsoft Foundry's two hosting options differ in fallback credit coverage. Hosted on Anthropic, the Messages API beta lists ten models: Claude Fable 5.2, 5.1 and 5, Claude Mythos 5.2 and 5.1, Claude Opus 5.6, 5.5 and 5, and Claude Sonnet 5.6 and 5.5. Hosted on Azure, it lists four, with no Fable model, no Mythos model and no Claude Opus 5.6. Fallback credit lowers the cost of retrying a refused request on another model.